**The effort setting and progress update frequency**

The effort setting affects how often Claude writes progress updates on Claude Platform. A progress update is a short note that Claude writes between tool calls, returned as a `thinking` block. At higher effort, Claude writes fewer of these notes. This holds for the models that support the beta feature: Claude Fable 5.2, Fable 5.1, Fable 5, Mythos 5.2, Mythos 5.1, Opus 5.6, Opus 5.5, Sonnet 5.6 and Sonnet 5.5. An application that runs at higher effort and wants more updates can ask for them in the system prompt.